A wine-distribution forecasting startup runs Claude entirely through a cloud provider. Its CTO assumes that client records and application links will be made there too, and has put "accept Anthropic's terms" on tomorrow's calendar.

Both assumptions need changing. For end customers to apply to Anthropic for zero data retention (ZDR), a platform that uses a cloud platform contacts its account team before accepting the Platform Zero Data Retention terms, since the team might need to set up access first. The call to the account team takes tomorrow's slot.

The cloud platform also doesn't take over the paperwork. User profiles (one per end customer) and the enrollment links that customers apply from are still created from an organization on the Claude API, set to **Customer use** and without HIPAA readiness. If the startup has no such organization, it asks the account team.